# Questions about personalizing the Claude Code interface

**Does a custom theme have to be written by hand?**

No. Open `/theme`, go to the last entry, **New custom theme…**, and select it. Claude Code asks you to name the theme and then lets you pick individual color tokens, the named colors of its interface, to override while a live preview shows them. Later, `Ctrl+E` on a highlighted custom theme opens it for editing.

**What does a small theme file look like?**

This one, stored at `~/.claude/themes/dracula.json`, leaves the dark preset in place and recolors only the prompt accent (`claude`), error text (`error`) and success text (`success`):

```json
{
  "name": "Dracula",
  "base": "dark",
  "overrides": {
    "claude": "#bd93f9",
    "error": "#ff5555",
    "success": "#50fa7b"
  }
}
```

**Which starting points can `base` name?**

Six built-in presets are available: `dark`, `light`, `dark-daltonized`, `light-daltonized`, `dark-ansi` and `light-ansi`. The default is `dark`, so the Dracula file would start from the same preset even with its `base` line removed. To put the same three colors on top of the light preset, change the value to `light`.

**How do I get the git branch or the model name at the bottom of the screen?**

A theme file deals with colors. To change what appears at the bottom of the Claude Code interface, configure a custom status line. It can present the git branch, the current model, the working directory, or other context.